Financial model templates differ in how they name and organize their tabs, so a review of every tab has to come before any data entry. That review establishes which tabs are present, which ones are specific to the template, how tabs depend on each other (for instance, which schedules feed the main statements), and where input cells and formula cells sit on each tab. Claude is given this checklist by the 3-statement-model skill in Anthropic's anthropics/financial-services repository.